To keep earlier reasoning intact in a multi-turn conversation with `claude-mythos-5-2`, avoid two mistakes. The first is filtering or editing what the model returned; each `thinking` block, empty or not, goes back unchanged on every turn. The second is replaying a stored conversation under the wrong account. Use the account that produced the conversation or one linked to it, because the API drops the `thinking` blocks of Claude Mythos 5.2 when another account produced them.